Several names that users type can end up setting one internal flag, whether through an alias, a negated form or a deprecated name. Because options interact at the level of internal variables, the analysis works there, and reports translate back to user-facing names. Each option's entry lists those names along with its internal variable, type, default value, the validation applied and its read sites. Claude follows this method in the Claude Security plugin's Configuration Interaction Audit for Claude Code.